**Worked example: an engineer was not paged**

An engineer reports that a service had trouble overnight and that no page reached them. The PagerDuty endpoint reference in the `pagerduty-api` skill, part of Anthropic's claude-tag-plugins repository, lists the calls that can narrow down the cause.

*Was an incident created at all?* A maintenance window suppresses incident creation for a service over a span of time. `GET /maintenance_windows` lists windows, and `GET /maintenance_windows/{id}` shows one. Windows are defined with `start_time`, `end_time`, `description` and the `services` they cover. If one covered the service that night, incident creation was suppressed.

*Was the engineer on call?* PagerDuty offers no `/users/{id}/oncalls` endpoint. The question is answered by filtering the on-call list instead, adding `since`/`until` for the night in question and `escalation_policy_ids[]` for the relevant policy:

```
GET /oncalls?user_ids[]={id}
```

*Did escalation reach the engineer's rule?* An escalation policy's `escalation_rules` run in order. The targets of one rule are all notified at the same moment, and the following rule fires only after `escalation_delay_in_minutes` and only if the incident remains unacknowledged. Suppose the engineer sits in the second rule and the first rule has a 10-minute delay. If a first-rule target acknowledged within those 10 minutes, the second rule never fired.

*How is the engineer set up to be reached?* `GET /users/{id}/notification_rules` returns the user's ordered rules, each of the form "after N minutes, notify via contact method X at urgency Y." The skill's reference describes these rules as the ground truth for "why didn't I get paged." The contact methods that the rules point to, covering phone, SMS, email and push, are at `GET /users/{id}/contact_methods`. Both paths also accept `POST`.